Personal Finance in Claude, Anthropic's feature for questions about connected bank and card accounts, gives answers in everyday language drawn from the user's balances and transactions. It also explains any financial term that is new to the user. Asked "What's an APR, and what has mine cost me this year?", Claude explains the term and then adds up the interest the user has been charged.